**Q: Is `medium` what Claude Sonnet 4.6 uses when the request has no effort field? It's the recommended level, so I figured it was the default.**

No. Recommended and default are different on this model. With effort omitted, Claude Sonnet 4.6 runs at `high`, which can bring latency you didn't plan for, so state the level explicitly.

For most applications, `medium` gives the best balance of speed, cost and performance, and it suits agentic coding, tool-heavy workflows and code generation. Keep `high` for complex reasoning and tasks where quality outweighs speed or cost. With the Python SDK:

```python
import anthropic

client = anthropic.Anthropic()

response = client.messages.create(
    model="claude-sonnet-4-6",
    max_tokens=4096,
    messages=[{"role": "user", "content": "Write a function that merges two sorted lists"}],
    output_config={"effort": "medium"},
)
```